"Helps with garage stuff" is the one-line summary a developer gave the repair-estimate instructions in his auto-shop management product. A colleague asks how Claude could tell from those words which requests they apply to.

The summary is the `description` field in the frontmatter of `SKILL.md`, the main file of an Agent Skill. At startup only each Skill's name and description are pre-loaded, and Claude reads `SKILL.md` once the Skill becomes relevant. A good description is therefore specific, includes key terms, and states two things: what the Skill does and when to use it.

```yaml
description: Drafts itemized car repair estimates from mechanic notes, with parts and labor lines. Use when the user asks for an estimate, quote or parts breakdown.
```

The first sentence gives the what and the second gives the when. Words such as "estimate", "quote" and "labor" are the key terms. The field must be non-empty, free of XML tags and at most 1,024 characters.